It is late in an on-call shift, and Hannah, a site reliability engineer at a publishing company, has only a terminal open. She needs to check on one job in the team's self-hosted agent environment without writing a program.

One curl command against the Claude API's beta Get Work Item endpoint is enough. A work item is a unit of work in a self-hosted environment, and the command returns detailed information about it:

```bash
curl https://api.anthropic.com/v1/environments/$ENVIRONMENT_ID/work/$WORK_ID \
    -H 'anthropic-version: 2026-10-21' \
    -H 'anthropic-beta: managed-agents-2026-04-01' \
    -H "Authorization: Bearer $ANTHROPIC_API_KEY"
```

Hannah sets `ENVIRONMENT_ID` and `WORK_ID` to the two IDs, and `ANTHROPIC_API_KEY` to a Claude API key. The environment key and the work item's `secret` are rejected here. Claude Platform on AWS and Claude Models on Google Cloud (Anthropic managed) use different URLs and their own credentials.